A translation agency runs self-hosted Claude Managed Agents with Docker Compose. One session, started after the last backup, holds a translated manual in `/workspace`, and the developer wants it out before the database restore finishes and removes it.

The files sit in a volume named `<project>-ws-<session-id>`, and a throwaway container can pack them into an archive. The developer reads both values from the volume's name and runs:

```bash
project=<project>
session=<session-id>
docker volume inspect "$project-ws-$session" >/dev/null &&
docker run --rm --pull never --user 0 --entrypoint tar \
  --mount "type=volume,source=$project-ws-$session,target=/workspace,readonly" \
  "$project-sandbox" -C /workspace -cf - . > "workspace-$session.tar"
```

The `docker volume inspect` line confirms that the volume exists, and the copy proceeds only if it succeeds. The container uses the `$project-sandbox` image, mounts the volume read-only, and writes the result to `workspace-$session.tar`. Afterward, `tar -tf` shows whether the manual is inside.